Resources are how outside material reaches an agent in Claude Managed Agents (beta). Uploaded files are supplied as resources, and so are attached repositories. A memory store, which gives the agent memory that persists across sessions, follows the same pattern: it is attached as a session resource whose type is `memory_store`. Session Resources fall under the `managed-agents-2026-04-01` beta header, which the SDK sets automatically on session calls.